A hostname such as `acme.ghe.com` is what an Owner types in when an enterprise wants Claude Code cloud sessions to run against GitHub Enterprise Cloud with data residency. The route to entering it is the GitHub Enterprise Server admin setup, the same procedure an Owner uses to connect a self-hosted instance. That procedure is part of GitHub Enterprise Server support on Team and Enterprise plans.